**Design note: how the ant CLI serves the Managed Agents session viewer locally**

Adding `--web` to `ant beta:sessions connect` moves a Claude Managed Agents session from the terminal into the browser:

```bash
ant beta:sessions connect sesn_011CZkZAtmR3yMPDzynEDxu7 --web
```

**Serving.** The CLI runs a server on `127.0.0.1` that hosts the Claude Console's session viewer. It prints the URL and launches the browser, unless `--no-browser` is given, and keeps serving until Ctrl+C. In the page you can message the agent, interrupt it, and allow or deny tool calls. For multiagent sessions the page covers every thread, whereas the terminal view tracks the primary thread, including exchanges between the session's agent and its delegates.

**Request path.** The page sends requests to the local `ant` process alone, and that process calls the API. Credentials never leave the CLI. Other machines cannot connect to the server.

**URL lifetime.** Each printed URL allows one opening, within 2 minutes. A reload of the same tab is fine, but viewing elsewhere takes a new run of the command.

**Launch mechanism.** In the latest `ant` version, the browser first opens a file in the system's temporary directory, which redirects to the URL. A browser unable to access that directory reports something like "File not found" or `ERR_FILE_NOT_FOUND`, and the URL remains unused.

**Recovery order.** On the machine running the CLI, paste the printed URL within 2 minutes. Failing that, stop with Ctrl+C, rerun with `--no-browser`, and paste the new URL. The last fallback is to press Ctrl+C and run without `--web` for the terminal view, which is also the route for a machine that has no browser.